**Who manages the key for a server-kept conversation?**

The key is server-managed. When the Claude API remembers an exchange between requests, it encrypts the data under that key and keeps it in memory. The protected data covers the conversation, the system prompt, and the tool definitions, which is why a continuing client can omit `system` and `tools` on later turns. The feature responsible is message threads, available in beta through the Messages API with the header `message-threads-2026-08-12`. It remains ineligible for zero data retention (ZDR) despite the encryption.